Mei's Model Context Protocol (MCP) proposal leaves every message body untouched. It only changes which HTTP status code a server returns in one case and what exit code a local server process ends with. She figures that no protocol tests are needed.

SEP-2484 (created 2026-03-27) says otherwise for Standards Track SEPs, the MCP proposals it covers. It defines observable protocol behavior as behavior a conformant peer can detect in any of three ways:

- messages on the wire
- transport-observable side effects: HTTP status codes, headers, connection lifecycle, OAuth redirects
- process-observable side effects for local transports: stdio stream content, exit codes

Her status code change falls in the second group, and her exit code change falls in the third. As a Standards Track SEP, her proposal is in scope and needs a merged conformance scenario with a traceability file before it can become `Final`.